When Anthropic has verified the identity of a plugin's developer, the Claude marketplace describes that plugin as Verified. The label appears in a listing's developer tier field and concerns who the developer is. One plugin showing Verified in that field is made by Markifact for tracking rankings, clicks and indexing in Claude: Google Search Console by Markifact.